Comparing fingerprints for a chess platform's tournament server, a developer ends up with one trusted certificate that matches no one's notes. His first instinct is to have it removed at once and close the ticket.

A Claude Enterprise MCP tunnel, which links Anthropic to tool servers in a private network, has a set order for an unrecognized certificate authority (CA) on the tunnel's page. He works with an Owner (Owner or Primary Owner) to follow the "Revoke an unused certificate" procedure. That procedure first rules out the harmless explanation: an old CA that an install still serves. If the CA remains unexplained after that check, the organization also carries out the response to a compromised MCP tunnel. This holds even if the Owner has revoked the CA, so revocation alone doesn't close the ticket.